**Sample memo: telling an eval's owner that the numbers are too coarse**

Below is an illustrative note about an eval for a ticket-routing prompt on the Claude API. It is sent before round 1 of a hillclimb, an iterative loop that changes the prompt and re-scores it. Resolution is checked at that moment and also before the first full pass, because finding the problem after several paid rounds is the expensive route.

> Something worth looking at before we start: the baseline has 25 cases at 2 reps each. For a pass-rate, the noise floor is roughly `1/sqrt(n·R)` for n cases and R reps, so ours is near ±14 points.
>
> The baseline is 70% against a ceiling of 100%, so headroom (ceiling minus baseline) is 30 points, and the floor fits under that. You said, however, that you would ship on an 8-point gain. A floor above either the headroom or the smallest shippable gain means the eval can't settle the question, and 14 is above 8.
>
> Options, in order of cost:
>
> 1. Run more reps. Nothing is cheaper, and a paired design gets more out of each rep.
> 2. Add cases. At 100 cases and 2 reps, the floor falls to about ±7.
> 3. Replace the binary pass/fail metric with a pairwise or continuous one.
> 4. Iterate on only the cases that discriminate between variants, then confirm on the full set at the end.
>
> Cases and reps act on the same noise, so for future evals we might budget both together while sizing the set, not afterwards.

The memo states the figures plainly and leaves the choice of lever to the owner.